**Anthropic Java SDK 0.4.0**

Version 0.4.0 of the Anthropic Java SDK was released on 2025-02-24 and had a single API feature: it added Claude 3.7 together with support for thinking. It arrived three days after 0.3.0 (2025-02-21) and three days before 0.5.0 (2025-02-27). Claude 4 models were added later, in version 2.0.0 on 2025-05-22.